**Sales playbook: a prospect asks for EFS or ZDR through your product**

Your company sells a product built on Claude, and a prospect wants it with Enterprise Frontier Safeguards (EFS) or with zero data retention (ZDR), which is available on certain models. The prospect would become an end customer, Anthropic's term for your own customer. Work through these points before you promise anything.

**Find the offering's classification first.** A promptable offering lets end customers give Claude open-ended instructions and receive open-ended output. A non-promptable one reliably limits the instructions, the output, or both. The classification should exist before anyone is served with EFS or ZDR, because it sets which end customers you can serve and how many user profiles you need.

**If the offering is promptable.** The prospect must be eligible for EFS at the moment you first serve them with it. That holds for every end customer of the offering, and ZDR eligibility follows the same rule. An ineligible prospect is not a lost sale: you can serve them with standard data retention and human review.

**If the offering is non-promptable.** Ask what is being offered and where it runs.

| Request | What applies |
|---|---|
| EFS on Claude Platform | You can serve all end customers. Eligibility is required only of those who store their own safety data and review their own Safety Cases. |
| EFS on a cloud platform | Begin with the requirements for each kind of offering. |
| ZDR | Ask your Anthropic account team how the eligibility check applies. |

**Watch the platform name.** Claude Platform on AWS belongs in the second row. It counts as a cloud platform, so don't quote the first row to a prospect who would be served there.